The Claude Code Security Reviewer Action reads custom false positive filtering instructions from a text file that the GitHub workflow points to. Setup takes two steps. First, create a text file containing the instructions, for example `.github/false-positive-filtering.txt`. Second, reference that file in the workflow step that uses `anthropics/claude-code-security-review@main`, by setting the `false-positive-filtering-instructions` input under `with:`.

```yaml
- uses: anthropics/claude-code-security-review@main
  with:
    false-positive-filtering-instructions: .github/false-positive-filtering.txt
```

The path `.github/false-positive-filtering.txt` is the documentation's example location.